# Code review: a setup script that drives Claude Code 2.1.330

The script under review prepares a build machine and then runs Claude Code with nobody at the keyboard. The comments refer to changes in Claude Code 2.1.330 (November 20, 2026).

```bash
set -e
claude auth login | tee login.txt                       # (1)
claude plugin install --json my-plugin > result.json    # (2)
claude -p "Clear the working folder with rm, then rebuild"   # (3)
```

**(1)** A later step reads values from the link saved in `login.txt`. The claude.ai sign-in link became much shorter in 2.1.330. Prefix this line with `CLAUDE_CODE_FULL_SIGN_IN_LINK=1`, which prints the full link. That variable was added for scripts like this one, and for cases where the short link shows an error.

**(2)** Nothing inspects `result.json`. The release added two fields worth checking. `commandFailed` marks a plugin install command that exited with an error, was killed or timed out. `commandPrinted` is true when the install command wrote to stderr. Stop the script on the first and log the second.

**(3)** Version 2.1.330 made more `rm` commands require approval when they target the root, the home folder, a top-level folder or the working folder. This job has no one to approve, and in that situation such commands are refused. Rework the cleanup so it doesn't depend on Claude deleting the working folder.

**On the planned follow-up:** the author wants to add `claude --teleport` with `-p`. In some setups, 2.1.330 changed `--teleport` to print the git commands for switching branch and leave them unrun. With `-p` it exits 1 until the branch has been switched, which would halt this script under `set -e`.